**Worked example: from one grant to an organization-wide practice at the Epilepsy Foundation**

David-Alexandre Jost, Chief Technology and Innovations Officer of the Epilepsy Foundation, described in a Q&A with Anthropic how a single grant became his model for wider AI adoption at the nonprofit.

*The groundwork.* Jost had been using Claude daily for about six months before he wrote the Foundation's AWS Imagine grant. By then, he said, Claude already had the context of how he works around Sage, the Foundation's Claude-powered epilepsy assistant, including how he talks about its technical pieces and thinks about its strategy.

*The result.* He put the submission together in one day. "Without Claude, I would have likely had to spend 4x as much time on this grant," he said, adding that the day went into shaping a strong story about Sage.

*The extension.* Jost's claim is that the context behind that one-day grant can help the whole organization, once staff know how to use it. He said the Foundation is planning to teach its core and development teams to build context in Projects and share it, so that people are not each starting from scratch.

*The rule behind it.* Across grants, analysis and rollouts, Jost said he comes back to one principle: "Ground it in what you can stand behind, and keep humans in the loop."

*The intended outcome.* He wants an Epilepsy Foundation where "AI helps us do more of the work that matters," while the organization remains confident that whatever it shows its community is both valuable and accurate.